The centered prompt box layout appears when a new Claude Desktop Code tab session shows the prompt box in the middle of the window. Under it, the first control is the folder menu, which lists recent folders and an Open a folder option, plus a Repositories submenu for cloud sessions and an Environments submenu for saved environments. The second control is the Runs on menu, where you select Local or Cloud. SSH connections and WSL distributions are in its Other machines submenu.